# Annotated Listing: Reading an `AnthropicAWS` Program Line by Line

The Python program below is a complete request to Claude Opus 5.6 (`claude-opus-5-6`) through Claude Platform on AWS, Anthropic's own service reached over AWS infrastructure. The numbered comments match the notes that follow.

```python
from anthropic import AnthropicAWS                        # (1)

client = AnthropicAWS()                                   # (2)
client.messages.create(                                   # (3)
    model="claude-opus-5-6",                              # (4)
    max_tokens=1024,
    messages=[{"role": "user", "content": "Hello"}],
)
```

**(1) The import comes from the main package.** Python has no separate AWS distribution. You install `anthropic` with its `aws` extra, an optional dependency group: `pip install -U "anthropic[aws]"`. Rust is arranged the same way, with a Cargo feature on the main crate. There, `cargo add anthropic --features aws` makes `anthropic::platforms::aws::Client::from_env()?` available.

**(2) Empty parentheses do not mean no configuration.** Given no arguments, the constructor looks in the environment for the region (`AWS_REGION`) and the workspace ID (`ANTHROPIC_AWS_WORKSPACE_ID`). Both are required and neither has a fallback.

**(3) Nothing here is specific to AWS.** From this line on, the object is used exactly like one built with `Anthropic()`. That covers `client.messages.create(...)` as well as beta calls under `client.beta.sessions.*`. Lines (1) and (2), which build the client, are the only ones that differ from a first-party program.

**(4) The model string has no provider prefix.** Readers coming from Amazon Bedrock may expect a leading `anthropic.`, since Bedrock IDs carry one. On Claude Platform on AWS, write the first-party name unchanged. Switching this program to the Sonnet model means writing `claude-sonnet-5-6`.